**`min / median / max` tokens per case**

`min / median / max` is the form in which an eval cost estimate for a Claude-powered app reports tokens per case. The underlying count is measured from the result rows of the pilot, the eval's first trial run, and it adds input and output tokens. If the eval is model-graded, the judge model's input and output tokens are added too. The mean by itself is not enough, because it hides the spread.